# Support contacts for Claude Desktop on 3P

Claude Desktop on 3P, the desktop app that routes model inference through a provider you configure (Amazon Bedrock, Google Cloud's Agent Platform, Microsoft Foundry, or your own LLM gateway), splits support between two parties after a move from Claude Enterprise. The cloud provider is the contact for the inference service. Anthropic is the contact for the desktop app and the rollout.